When a customer is frustrated or has escalated, the reply should acknowledge them with more empathy than usual, arrive with urgency, and lay out a concrete action plan whose commitments are specific. Feedback loops with that customer should also be shorter. These are the tone adjustments that Anthropic's customer-support plugin, in the anthropics/knowledge-work-plugins repository, gives Claude through its `/draft-response` skill.